**Q: I'm new to Claude Code cloud sessions. How do I let them talk to my company's own API and package registry?**

Open the cloud environment for editing, select **Limited** in the **Network access** selector, and enter one domain per line in the **Allowed domains** field. A leading `*.` matches every subdomain:

```text
api.example.com
*.internal.example.com
registry.example.com
```

This is how you add domains that aren't in the default allowlist of package registries, GitHub, and cloud SDKs. An organization-shared environment opens read-only in that dialog, so an Owner changes it from the **Cloud environments** page in admin settings.

If your organization has the unified HIPAA configuration applied, these steps don't apply. An Owner allows domains through a different procedure.